**Q: My client asked me to keep this agent's cost down. It's a Claude Managed Agents team on `multiagent_20261001`. What should I do about workflows?**

Switch them off explicitly. Dynamic workflows, the runs that handle many-piece jobs such as reviewing hundreds of documents, are on by default for this beta type. Omitting the member leaves them on, and only this setting in the `multiagent` block disables them:

```python
"workflows": {"type": "disabled"},
```

That is the right choice when cost has to stay low or when workflows are unwanted. In other cases, set them up in three parts: write `"workflows": {"type": "enabled"}`, add a line to the agent's `system` prompt saying when to start a run, and give each session a budget through `sessions.create()`.